Late on a Sunday, a solo developer finishes a server that lets Claude look up public tide tables. Used to grant programs with fixed deadlines, he starts hunting for the date when Anthropic next accepts entries.

There is no window to wait for. The Connectors Directory developer portal at claude.ai/directory/manage is always open for new submissions of connectors, which are remote MCP servers and MCP Apps. He can open the portal, select **Submit new**, and choose **MCP connector** whenever he is ready.

Readiness is what matters: submitting takes any paid Claude plan, a remote server with an `https://` URL, and tools that each have a `title` and a `readOnlyHint` or `destructiveHint` annotation. An always-open portal doesn't mean a fixed turnaround, since some submissions get a review from a person and those times vary with queue volume.